Waiting around for results is what most AI systems ask of their users, in the view of Anshul Ramachandran, who said his company made its own system quick enough to feel like real-time collaboration with the developer. That company is Windsurf, an AI coding platform that uses Claude. Speed is one of two fundamental challenges that Anthropic's customer case study says Windsurf addresses, and codebase understanding is the other.